**Q: Reading the Claude API reference, it looks like updating an organization API key uses the same URL as retrieving one. Is that correct?**

A: Yes, the path is identical and the HTTP method decides which operation runs. Update API Key uses POST, and Retrieve API Key uses GET:

```
POST /v1/organizations/api_keys/{api_key_id}
GET  /v1/organizations/api_keys/{api_key_id}
```

In both, `{api_key_id}` is the ID of the key. The update path ends at the ID with no suffix. The other POST operations on a single key each add one: `/enable`, `/disable` or `/revoke`.